After returning one batch of attendance figures, a theater's box-office forecaster expects the output of Claude's script in the very next reply. Instead, another request for figures shows up, and the developer wonders whether the follow-up was malformed.

This is normal with programmatic tool calling on the Claude Messages API, where code in the `code_execution` tool calls the app's own tools. The `code_execution` block's result arrives only once the code completes, and that can take more than one round of tool results. The loop should keep answering `tool_use` responses.

Each follow-up user message has the same form as for a waiting server tool: only `tool_result` blocks, one for each client `tool_use` block. Content after them triggers a 400 `invalid_request_error` that includes `only tool_result blocks are allowed`. The request must also pass back the `id` found in the response's `container` field.